After a round of hires and departures at a nonprofit, the office manager asks Gideon a simple question: is the list of people in Claude up to date? He has been scrolling through names and ticking them off against a printout.

The nonprofit is on the Claude Enterprise plan and uses SCIM provisioning, which syncs members and groups from its identity provider through the WorkOS integration. Gideon has two ways to check whether membership and groups are current. He can go to Organization settings > Members and click "Export CSV" to download the current view of the organization's membership. He can also go to Organization settings > Organization and access and click "Manage SCIM" to see what WorkOS currently holds for the organization. The first option shows the organization's member list, and the second shows the integration's record.